**Q: Hi! My little Ruby app uses Claude's tool runner, and I'd love to print the reply live, plus the tool arguments as they come in. Possible?**

Yes, through `each_streaming`. The Ruby SDK's tool runner is a beta helper that runs your tools and loops with Claude. Its `each_streaming` method yields a stream per turn, and you match event classes inside it: `TextEvent` has `text`, and `InputJsonEvent` has `partial_json`. `CalculateSum` below is your own tool class.

```ruby
client = Anthropic::Client.new

runner = client.beta.messages.tool_runner(
  model: Anthropic::Model::CLAUDE_OPUS_5_6,
  max_tokens: 1024,
  tools: [CalculateSum.new],
  messages: [{role: "user", content: "What is 15 + 27?"}]
)

runner.each_streaming do |stream|
  stream.each do |event|
    case event
    when Anthropic::Streaming::TextEvent
      print event.text
    when Anthropic::Streaming::InputJsonEvent
      print event.partial_json
    end
  end
  puts
end
```